Two lines in a Claude API prompt disagree about response length, a third repeats an earlier rule, and a fourth is out of date. Fixing them could change the answers, and it may not shorten the wait. For that reason, latency work counts each fix as a proposal and calls it a win only after an eval confirms unchanged quality and timing confirms a shorter wait on that same workload. Instructions with these faults are what `/claude-api prompt-audit` catches.